To securely reach and analyze Flourish client data from inside Claude, the Claude marketplace offers a connection built on the Flourish MCP Server, a server that supplies Claude with Flourish tools such as `flourish_list_users` and `flourish_get_rates`. In the marketplace it appears under the name Flourish Financial, and its page is at claude.com/marketplace/plugins/flourish-financial.